Priya is building a recipe-planning bot with the TypeScript Agent SDK. She wants to continue a chat next week but cannot find the handle that identifies the conversation.

The identifier is already in the output she is looping over. Any received message carries it in the `session_id` field, so she can copy it inside her `for await` loop:

```typescript
const initialQuery = query({
  prompt: "Remember this number: 42",
  options: { model: "claude-opus-4-7" }
});

let sessionId: string | undefined;
for await (const msg of initialQuery) {
  sessionId = msg.session_id;
}
```

Once stored, that value goes into `options.resume` of a later `query()` call to continue the session. The same assignment, `sessionId = msg.session_id`, works over `session.stream()` in the V2 session API, but only on Agent SDK 0.2.x, since V2 is unsupported and was removed in 0.3.142.